**Q: My customer says they ran the setup for their EFS bucket, but I can't pick it for a workspace in the Claude Console. I also closed the dialog yesterday. What now?**

The bucket can't be selected for a workspace in the Console until its test passes. Because you closed the dialog box, click **Finish setup** beside the bucket, and then click **Test setup**. With the dialog still open, you would go straight to **Test setup**.

If you're working through the Admin API, activate the bucket as you would your own. Either route comes after the customer confirms that they ran the setup, and for Google Cloud Storage, after a 10-minute wait for the grants. This applies to Enterprise Frontier Safeguards (EFS), in beta on Claude Platform.